Beatriz teaches pottery classes and has never linked any accounting or payment tool to Claude. She assumes that rules out getting advice on what to promote, or that she would get a lesser version.

The content-strategy skill in Anthropic's Small Business plugin says otherwise: running with no connectors "is a supported path — not a degraded one." Claude asks her to export her sales history and upload it, and it names the export by the label she will actually see in her app, so she can find the right report.

If Beatriz has no export handy, she can paste a list of what sold and roughly when. That also works, and Claude runs the analysis on it, but the skill has Claude say plainly that the read is rougher.